**Does `:succeeded` mean I got a complete answer?**

*My Ruby pipeline saves every Claude API Message Batch result whose type is `:succeeded` as a finished answer. A few saved rows stop mid-sentence. Shouldn't those have been marked as errors?*

They are classified as expected. In Message Batches, the result type `:succeeded` includes refused replies and cut-off replies along with complete ones. To tell them apart in the Ruby SDK, read `result.message.stop_reason`, the field that says why the reply ended, before you treat the text as final.

```ruby
client.messages.batches.results_streaming(batch.id).each do |entry|
  result = entry.result
  next unless result.type == :succeeded
  puts "[#{entry.custom_id}] #{result.message.stop_reason}"
end
```

Saving the stop reason next to each row's text lets you find the refused and truncated replies by `custom_id` later.